**Timeline: how Claude Code 2.1.348 builds on the two versions before it**

Some entries in Claude Code 2.1.348 make more sense next to earlier releases in Anthropic's changelog.

**2.1.346.** This is the version whose handling of the self-hosted runner's `--nested-model-access` flag 2.1.348 later returned to.

**2.1.347.** Claude Code added a check on macOS, Linux and WSL that refuses to `rm` your home folder, the whole disk or a top-level system folder, even in a script. It does not apply on self-hosted runners or with a temporary config folder.

**2.1.348, on Windows.** A narrower check came to Git Bash. It refuses an `rm` of the home folder typed directly in a Git Bash command, but it does not cover a script, `bash -c` or PowerShell. The release also made Bash commands quicker on some slow PCs where Git Bash takes over 10 seconds to start, and on those PCs passphrase-protected keys need an SSH agent before `ssh` can use them.

**2.1.348, on the self-hosted runner.** In a breaking change, `--nested-model-access` went back to its 2.1.346 behavior, meaning no nested model access under server-managed settings or Anthropic-managed git. Another breaking change set requirements for custom `git` wrappers during git reads without workspace trust: a wrapper must allow `--exec-path`, `rev-parse` and `config`, and hand on `PATH` and `GIT_*` variables. New orchestrator metrics report when all `spawn-runner` hook slots are busy and when failures could not be reported to Anthropic.